**Q: I always upgrade to the latest of everything. For the Claude Academy course "Building with the Claude API", I should swap in a newer model and the newest SDK, right?**

Not for this course. It is written for the model `claude-haiku-4-5` and for the Python package pinned as `anthropic<1`, meaning a version below 1. Keep both from the first lesson to the last:

```bash
%pip install "anthropic<1" python-dotenv
```

```python
model = "claude-haiku-4-5"
```

Newer models and newer package versions reject settings that later lessons teach. Two examples are temperature and prefilled assistant messages. An upgrade would mean those settings get refused when you reach the lessons that use them, so stay with the course's model and package version.